When `httpx2.alias_httpx()` raises `RuntimeError`, something in the process has already imported `httpx` or `httpcore`. The function makes those two names resolve to `httpx2` and `httpcore2` for applications on `anthropic` Python SDK 1.x, and it cannot run after either original has loaded. Moving the import and the call to the very first lines of the application's entry point resolves the error. A second call causes no trouble, because it is a no-op.

```python
# raises RuntimeError
import httpx
import httpx2
httpx2.alias_httpx()

# works
import httpx2
httpx2.alias_httpx()
import httpx
```